`/ip-legal:customize`, a skill in the ip-legal plugin of Anthropic's claude-for-legal repository, tells Claude to flag guardrail degradation when a user edits their IP practice profile. It calls three markers load-bearing and says not to remove them: the `[review]` flag, source attribution tags, and `[verify]` tags on cited authorities. It also treats clearance confidence as load-bearing on the output of the `/clearance` command and says not to suppress it.